**Glossary: the vocabulary of workflow runs in Claude Managed Agents**

These terms apply to dynamic workflows in Claude Managed Agents (beta, header `managed-agents-2026-04-01`). A workflow is a program an agent writes to run many agents and combine their results, and a workflow run is one execution of it.

**Archived thread.** A run's thread that the server has closed. The server creates a session thread for each agent as the workflow needs it and archives it by the end of the run at the latest, so your client doesn't have to. The thread remains in the thread list with status `terminated`.

**Inline agent.** An agent the workflow defines itself. Its thread's `agent` field (`Agent` in C# and Go) has `type` `inline` and carries no `id` or `version`.

**Phase.** A stage the workflow declares. The run's first event, `workflow_run.created`, lists them:

```json
"phases": [
  {"id": "wrph_01Kd3a1f3", "name": "Read the contracts", "description": "Reads each contract for the clause."},
  {"id": "wrph_01Kd3b7c9", "name": "Reconcile the findings", "description": null}
]
```

Events such as `workflow_run.phase_started` point to a phase with `workflow_run_phase_id`. That value is an `id` from this list, though the API doesn't guarantee it.

**Predefined agent.** An agent you put in the `predefined_agents` list of `workflows` in `multiagent`. Its thread shows that agent's `id` and `version`, as does the thread of a subagent you listed.

**Prefixes.** In the contract-review example's events, an event's own `id` begins with `sevt_`, a `workflow_run_id` with `wrun_`, and a phase ID with `wrph_`. Each event also has a `processed_at` timestamp, such as `"2026-10-09T14:01:45Z"`.

**Result.** The `result` field of `workflow_run.status_ended`, the run's final event. It can be `{"type": "completed"}`, or an error such as `{"type": "error", "error": {"type": "timeout_error", "message": "..."}}`. That `message` is safe to log.